**Q: I'm new to Zoom Rivet. In what order does an app come together when it starts up?**

The Rivet SDK skill in the partner-built Zoom plugin for Claude (GitHub repository anthropics/knowledge-work-plugins) confirmed a three-part lifecycle across the Zoom Rivet samples it validated. First, each module client is instantiated with its auth options and its receiver options. Second, the handlers are registered before startup or close to it. Third, the start call bootstraps the receiver/server:

```js
client.start()
```

So, in the samples the skill examined, authentication and receiver settings go in when the module client is created, handler registration happens around startup, and `client.start()` is the call that brings the receiver/server up.